**Runbook: MCP changes on a bare-process runner**

Scope: a Claude Code self-hosted runner that runs directly on a Linux or macOS host, outside a container. Self-hosted environments are in public beta on Team and Enterprise plans.

**Add a server for all sessions.** As the runner's user, run the following, then restart the runner:

```bash
claude mcp add --scope user sidecar -- /usr/local/bin/mcp-sidecar
```

The restart is necessary because the runner snapshots host config a single time, when it starts.

**Find the file the runner reads.** It's `.claude.json`, located beside the `~/.claude/` directory. Of its contents, sessions receive only the `mcpServers` key, never account state or project history. Setting `SELF_HOSTED_RUNNER_HOST_CONFIG_DIR` makes the runner read `.claude.json` from that directory.

**Stop seeding host servers.** Point `SELF_HOSTED_RUNNER_HOST_CONFIG_DIR` at an empty directory and restart.

**Supply servers from a file.** A wrapper script, set with `--exec-path`, is started in place of the Claude Code binary for each session. End it like this, with the flag after `"$@"`:

```bash
exec "$CLAUDE_RUNNER_CLAUDE_BIN" "$@" --mcp-config /etc/claude/mcp.json
```

The wrapper has to hand its full environment to the child, which `exec` does. That keeps the file's servers running when the session's delivered servers are updated mid-session. On versions before v2.1.299, the first such update that didn't name them shut down the file's stdio, HTTP, and SSE servers.

**Control MCP tool search.** Set `ENABLE_TOOL_SEARCH` in the runner's environment. Every session the runner spawns inherits it.